Having a second AI agent check what a first agent produced often helps, Anthropic says, just as it does when the workers are human. One agent carries out the task, and a separate agent is assigned to review the result. According to Anthropic's June 24, 2026 article "Building effective human-agent teams," this split is often called the "Doer-Verifier" agent harness.